**Auto-caching for multi-turn applications**

Auto-caching is what Anthropic recommends for updating cache breakpoints in multi-turn applications such as agents. A breakpoint marks how far the Claude API writes context into the prompt cache. In an application with many turns, Anthropic advises moving that breakpoint to the latest message so that the cache stays up to date. Its April 2, 2026 article on agent harness design lists this principle as "Update breakpoints."